**Identifying an IAM user across a rename on a Bedrock agent**

A rename gives an IAM user a different ARN while its unique ID stays the same. For a Managed Agents agent on Amazon Bedrock, the Anthropic Terraform provider exposes both values as read-only strings: the ID as `iam_user_id`, and the ARN, as it stood when the request was made, as `arn`. Look for the pair under `created_by.iam_user_actor` on the `anthropic_beta_bedrock_agent` resource.